The Task 5 (Report Assembly) workflow of the initiating-coverage skill, in the equity-research plugin of Anthropic's financial-services repository, addresses token use directly. Its final reminder opens with the instruction "Use whatever tokens are needed to deliver a complete, professional report." It also covers the case where the budget gets tight: running low on tokens is described as expected and acceptable for this task, and Claude is told to keep going. The task in question is assembling the final equity research initiation report.